An event-planning software company is rearranging its Claude traffic and hates the idea of repeating the work next quarter. Client requests are being split by eligibility for zero data retention (ZDR), and its own internal tools need a home as well.

Ordinarily, a platform keeps its own usage in a third workspace, account, project or subscription, apart from the two groups of end customers (its client companies). This company also plans to adopt Enterprise Frontier Safeguards, which changes the advice: its own usage goes in a separate organization instead, so that the traffic moves only once.

The developer shouldn't create that organization on impulse. A new organization might start without Legacy ZDR, so the company plans its setup with the Anthropic account team before creating it.